**Q: I'm new to JWTs. How does my Claude for Office bootstrap endpoint confirm that the Entra token's signature is real, and should I write that part myself?**

Use a library rather than writing it. The bootstrap endpoint, the handler you host to return per-user config to the add-in, verifies the signature against Microsoft's JWKS, its set of signing keys, at this address:

```
https://login.microsoftonline.com/<TENANT_ID>/discovery/v2.0/keys
```

The bootstrap command in the claude-for-msft-365-install plugin names a library choice for three platforms:

- `jose` for Node
- `PyJWT` + `cryptography` for Python
- `Microsoft.IdentityModel.Tokens` for .NET

Its reason is blunt: "Hand-rolled JWT verification is where security bugs live."